Wiz's Go PDF library, built with Claude Code as a migration of the Python library pypdf, was deployed to production within days. Anthropic's customer story about the cloud security company says it processes PDFs at least 2x faster than the original Python implementation. It fully replaced the earlier solution, in which Python ran inside a resource-intensive sandbox, essentially a mini virtual machine, that had constrained the company's Data Security Posture Management team.